Midway through replacing hand-written requests with the TypeScript SDK, a developer at a subtitle-translation service gets stuck. Two calls from the old reporting job have no matching SDK method, and he wonders whether they were shut down:

```
GET /v1/organizations/usage_report/messages
GET /v1/organizations/cost_report
```

Both still work. They are the Admin API's older usage and cost reports, now legacy but supported. They are not in any Anthropic SDK, so no method exists to find, and they must be called with raw HTTP against `https://api.anthropic.com`.

He can leave those two requests as they are while the rest of the job moves to `client.beta.organization`. If he wants usage and cost data through the SDK, the Usage and Cost Analytics API offers it at `.analytics.usage` and `.analytics.cost`, for Console and Claude Enterprise organizations alike.